With a demo due Friday, a developer at a wedding-planning startup has started wiring up Playwright by hand so that Claude can look through florists' websites. Most of the week is going into browser plumbing.

A published driver may remove that work. The browser toolset in the Anthropic Python and TypeScript SDKs (beta) needs a driver, the class that operates the browser, and three partners publish one for it: Browser Use, Browserbase (a Stagehand driver), and E2B. With a provider's driver, an agent takes a few lines of code. Set it up as the provider's docs describe, pass the driver instance itself as an entry in `tools` to the tool runner, and close it when finished, because the runner never does.

Before using anything but a throwaway browser, write a URL policy and pick a profile with no sign-ins you wouldn't hand to Claude.